**Q: Sounds like a stateful feature to me. If a request has a system-role entry inside `messages`, doesn't that knock it out of zero data retention?**

It doesn't. Requests to `/v1/messages` that contain `role: "system"` messages have the status eligible for zero data retention (ZDR). Using a mid-conversation system message is therefore not, by itself, a reason for a request to fall outside ZDR.

The feature isn't stateful on the server either. It is a request-shape capability of the Messages API: the message flows through the standard inference path, and nothing is stored server-side after the response.

Keep one qualifier attached to that status: restrictions apply to Covered Models. The eligibility is not unconditional across every model that supports the feature.